**Worked example: a batch of computer use actions fails partway**

An application uses the `computer_toolset_20260801` toolset on the Claude API to drive a desktop. Suppose one response holds three `tool_use` blocks: a `left_click`, a `type` and a `screenshot`. Several computer actions in a single turn form a batch action.

The application begins with the click and finds that the coordinate lies outside the display bounds. It stops there. The typing was planned on the assumption that the click had worked, so running it now could send text to the wrong place.

All three calls still get an answer. The application sends this `user` message, with IDs shortened for reading:

```json
{
  "role": "user",
  "content": [
    {
      "type": "tool_result",
      "tool_use_id": "toolu_click",
      "toolset_name": "computer",
      "content": "Error: Coordinate is outside the display bounds.",
      "is_error": true
    },
    {
      "type": "tool_result",
      "tool_use_id": "toolu_type",
      "toolset_name": "computer",
      "content": "Not executed: an earlier computer action in this turn failed.",
      "is_error": true
    },
    {
      "type": "tool_result",
      "tool_use_id": "toolu_shot",
      "toolset_name": "computer",
      "content": "Not executed: an earlier computer action in this turn failed.",
      "is_error": true
    }
  ]
}
```

The first block reports the real failure in a short description that the application wrote. The other two carry the halt text, which marks calls that were skipped rather than attempted. Had the click been in bounds but failed to run, or had a screenshot capture failed, the error block would have the same fields and a message describing that problem.

The agent loop, the code that alternates between running calls and returning results, sends this message to Claude. If the next response has member tool calls, it runs them. If it has none, the loop is finished.